At a meetup, a backend developer named Stelian watched a demo of a new, still-experimental way of working in the terminal assistant. The presenter was on a personal subscription. Stelian's employer uses Google's own managed platform, and he has learned to expect that newer capabilities skip his setup.

The feature in the demo was Claude Code's Code Mode, and his provider isn't the obstacle. Code Mode is available on every provider: a Claude subscription, the Anthropic Console, Amazon Bedrock, Claude Platform on AWS, Google Cloud (Anthropic managed), Google Cloud (Google managed), and Microsoft Foundry. The same two caveats hold on all seven: Code Mode is experimental, and requirements apply. Stelian has no reason to change providers for it. He should check the Code Mode requirements against his setup and treat the feature as experimental when he proposes it to his team.